**`user.interrupt` closes no workflow run**

`user.interrupt` ends no dynamic workflow run in a Claude Managed Agents (beta) session, so `sessions.update()` on the `agent` keeps returning `workflow_run_open` after one. Runs close in two ways: you ask the agent to stop them, or you wait until each has sent `workflow_run.status_ended`. Waiting has a catch, because a paused run might not end by itself. The same two routes apply before archiving or deleting the session, with one more condition: send that request only when the session is `idle`.